# Fill-in worksheet for the Connect workload wizard (Idira SWA)

Complete this sheet before opening the Claude Console to federate an Idira Secure Workload Access (SWA) workload to the Claude API. It assumes spiffe-helper writes the workload's token, a JWT-SVID, to a file.

**A. Permissions.** You must be allowed to create service accounts, federation issuers and federation rules.

**B. SPIFFE ID.** Fill in your SWA node group's template. The defaults:

- Kubernetes: `spiffe://<trust-domain>/<node-group>/ns/<namespace>/sa/<service-account>`
- Unix hosts: `spiffe://<trust-domain>/<node-group>/workload/<identifier>`

Write the values for the place spiffe-helper runs, since SWA identifies spiffe-helper itself. In a cluster, that is the pod's namespace and Kubernetes service account. A custom template, or an ID containing a pod or container name, is a special case to review before going on.

**C. Issuer.** Choose a `name`, set `issuer_url` to the trust domain's issuer URL, and use `"jwks": {"type": "discovery"}`.

**D. Rule.** Put the whole of B in `subject_prefix` so that only this workload gets access:

```json
{
  "name": "swa-prod-my-service-account",
  "issuer_id": "fdis_...",
  "match": {
    "subject_prefix": "spiffe://prod.example.com/k8s-nodegroup/ns/my-namespace/sa/my-service-account",
    "audience": "https://api.anthropic.com"
  },
  "target": {
    "type": "service_account",
    "service_account_id": "svac_..."
  },
  "workspace_id": "wrkspc_...",
  "oauth_scope": "workspace:developer",
  "token_lifetime_seconds": 600
}
```

**E. Service account.** Decide which Anthropic service account the workload acts as.

Now visit `platform.claude.com/keys/workload-identity`, click **Connect workload**, select **New provider**, then **Custom OIDC**. The wizard creates the resources and displays a test snippet whose IDs go into the workload's environment variables. Once those are set, check the token's claims to confirm B. The values in C and D also work with the Admin API.